**Q: How does my MCP client ask for a particular call to run as a task?**

It doesn't. In SEP-2663, the Model Context Protocol (MCP) Tasks Extension proposal created on 2026-04-27, task creation is server-directed. Your client only signals that it supports tasks (asynchronous handles that it polls for a result) by including the extension in its per-request capabilities:

```jsonc
{
  // Other request parameters...
  "params": {
    "_meta": {
      "io.modelcontextprotocol/clientCapabilities": {
        "extensions": {
          "io.modelcontextprotocol/tasks": {},
        },
      },
    },
  },
}
```

The server then decides, request by request, whether to materialize a task. Declaring the capability does not mean the client requires a task, so handle both a task and a standard result. SEP-2663 is a Final historical record, and the current MCP specification governs if they differ.